# Decision guide: which HubSpot structure fits the need

HubSpot's CRM offers properties, pipelines, lists and custom objects, each with its own endpoints. This guide uses the paths in the API reference of the hubspot plugin in anthropics/claude-tag-plugins.

**If an existing object type needs another field,** use a property. `POST /crm/v3/properties/{type}` creates a custom one from `{name, label, type, fieldType, groupName, options?}`. Existing definitions come from `GET /crm/v3/properties/{type}` for the whole set and `GET /crm/v3/properties/{type}/{name}` for one property with its `options[]`.

**If deals or tickets move through stages,** use a pipeline. `{type}` in `/crm/v3/pipelines/{type}` is `deals` or `tickets`. A `GET` there returns all pipelines and stages, a `POST` with `{label, displayOrder, stages}` creates a pipeline, and stages live under `/crm/v3/pipelines/{type}/{id}/stages`.

**If contacts, companies or other records need grouping for marketing segmentation,** use a v3 list. `POST /crm/v3/lists/search` with `{query, offset, count}` finds a list by name, and `GET /crm/v3/lists/{listId}/memberships` returns its record IDs. Adding or removing members directly works only on MANUAL and SNAPSHOT lists, never DYNAMIC ones, through `PUT` on `/crm/v3/lists/{listId}/memberships/add` or `/memberships/remove` with `[recordId, ...]`.

**If no built-in object type fits,** define a custom object. Schemas are listed, read, created, updated and deleted under `/crm-object-schemas/v3/schemas`. One schema includes `objectTypeId` (`2-<n>`), `fullyQualifiedName` (`p_<name>`), `properties`, `associations`, `primaryDisplayProperty` and `requiredProperties`. After the schema is defined, its records use the generic object endpoints, at `/crm/v3/objects/{objectTypeId}` or `/crm/v3/objects/p_{name}`.